Plugin files, and in a local session Claude Code's own plan files, are the locations that Claude's file tools may read beyond an administrator's allowed folders in a Claude Desktop Code session. Writing those plan files is also permitted when the session is in **Plan** mode. Apart from these cases, the app holds the file tools to the allowed roots, which are the folders listed in `allowedWorkspaceFolders`.